**Comparison: how demand rises for Below and Above students**

Rule R7 of the science reference for Anthropic's `k12-lesson-differentiation` skill requires every level's worksheet to sequence tasks with progressive cognitive demand. The Below and Above tiers are handled with different tools.

**Below: supports are withdrawn.** Embedded scaffolds, the supports printed on individual tasks, shrink across the worksheet.

| Task | Embedded scaffolds | Pattern |
|---|---|---|
| Observation task | Up to 2 | Structured |
| Representation task | Up to 1 | Guided |
| CER task | 0–1 (header-level frame allowed) | Productive struggle |
| Reflection prompt | 0 | Independent |

CER stands for claim, evidence, reasoning. When no formative assessment data is available, the primary Below scaffold is the sensemaking conflict frame "I thought ____ but I observed ____". Scaffolding then runs from structured observation prompts to misconception-surfacing sentence support to a CER frame, and the explanation content is never pre-scaffolded.

**Above: new thinking is added.** An extension draws on at least one of these types.

| Type | What it involves |
|---|---|
| Engineering application | Designing a solution with the science concept |
| Counter-phenomenon or anomalous case | A situation where the phenomenon behaves differently, requiring generalization |
| Quantification (grades 3+) | Tying the qualitative explanation to a mathematical relationship |
| Forward PE preview | A conceptual element, not just vocabulary, of the next NGSS Performance Expectation in the disciplinary core idea progression |
| Scientific argumentation | Evaluating a competing explanation, finding evidence against one's own claim, or writing a rebuttal |
| Societal/ethical dimension (grades 6–12) | Connecting the phenomenon to a real-world problem or decision |